`example_policy` in `run.py` and `examplePolicy` in `run.ts` are the example URL policy that the Browser Toolset Quickstart (anthropics/claude-quickstarts) passes to the toolset. The policy admits only the empty tab and http(s) pages on the hosts listed in `ALLOWED_DOMAINS`, subdomains included. That variable is comma-separated and defaults to `example.com,iana.org`; when it is set but empty, no host is admitted. The README says the policy shows where a policy goes and is not a production policy.